**How to give Claude a build-and-test loop with the bash tool (Python SDK)**

The Claude bash tool is a client tool: Claude names a command in a `tool_use` block, and your application executes it in a shell that it owns. A development loop takes four steps.

1. Declare the tool in a Messages API request.

```python
client = anthropic.Anthropic()

response = client.messages.create(
    model="claude-opus-5-6",
    max_tokens=1024,
    tools=[{"type": "bash_20250124", "name": "bash"}],
    messages=[{"role": "user", "content": "Run the test suite."}],
)
```

2. Keep one bash process alive between turns. Session state lives on the client side, so preserving the working directory and environment variables is your application's job.

3. Run the requested commands. Typical development work looks like this:
   - Tests: `pytest && coverage report`
   - Builds: `npm install && npm run build`
   - Git: `git status && git add . && git commit -m "message"`

   In long-running agent workflows, Git can also act as a checkpoint-and-recovery mechanism.

4. Send the output back. Nothing streams to Claude while a build is running. Claude sees the text only when your next request contains the `tool_result`.

If the task involves changing code, add the text editor tool as well. The two tools complement each other: Claude modifies a file through the text editor tool, then asks the bash tool for the command that runs it. Keep the Git command in its `-m "message"` form, since the bash session can't run `vim` or anything else that waits for input on stdin.